Broken or disabled internal links and missing SEO fields are two of the problems a beehiiv publisher can have checked on a website, along with its navigation, redirect chains, image alt text and visibility to AI crawlers. A scored review of those six areas, carried out in read-only fashion, is the job of audit-website, which comes with the Beehiiv plugin listed in the Claude marketplace.